`max_tokens` should be about twice the output expected from Claude Opus 5.6, with thinking counted, when a request uses structured outputs or strict tool use. The reason is that a response can use more output tokens than it returns. In the Java and PHP SDKs the parameter is `maxTokens`, and in the C# and Go SDKs it is `MaxTokens`.